**`php-lsp`, `ruby-lsp` and `lua-lsp`**

These Claude Code code intelligence plugins give Claude diagnostics and code navigation in terminal sessions, each through a language server binary that you install first:

- `php-lsp` handles PHP and uses `intelephense`, installed with npm.
- `ruby-lsp` handles Ruby and uses a binary that is also named `ruby-lsp`, a gem.
- `lua-lsp` handles Lua and uses `lua-language-server`, available from Homebrew, a Linux package manager or its releases page.